# Questions administrators ask after a Claude Code plugin rollout

**How do I check that the rollout arrived?**
On a single machine, start Claude Code and run `/plugin`; the marketplace (the plugin catalog) and its plugins appear in the list. In CI, add `--output-format stream-json --verbose` to `claude -p` and look under `plugins` in the `init` event for the loaded plugins.

**Our MDM policy works on laptops. Why do cloud sessions lack the plugins?**
A cloud session in an Anthropic-hosted environment receives server-managed settings only, and it waits for them before installing plugins. MDM policies and managed settings files never leave the user's machine.

**The plugin is in our seed, but it doesn't load. What is missing?**
A seed is a plugins directory built ahead of time and named by `CLAUDE_CODE_PLUGIN_SEED_DIR`, and its plugins aren't enabled automatically. Each one you want loaded needs an `enabledPlugins` entry, either in managed settings or in the repository's `.claude/settings.json`.

**How can I tell that a plugin came from the seed?**
Run `claude -p` with `--output-format stream-json --verbose` in the image. Each loaded plugin's `path` in the `init` event's `plugins` list should fall under the seed directory, for example `/opt/claude-seed/cache/your-marketplace/code-formatter/1.0.0`.

**Why does updating a seed marketplace fail?**
Seeds are read-only. Claude Code writes nothing to them and forces `autoUpdate` off for their marketplaces. Both `claude plugin marketplace update <name>` and `remove` without `--scope` fail on a seed marketplace, with a message naming the seed directory.

**Can a user opt out of a seed plugin?**
When the repository's settings enable it, yes: the user runs `claude plugin disable`. Removing the marketplace isn't the way to opt out.